At a hotel group, the concierge agent's configuration changes whenever someone clicks through a settings screen, and nobody reviews it. The team's workaround is a wiki page of screenshots. They would like agent changes to go through pull requests like the rest of their code.

`ant apply` supports this. Version 1.30.0 of the `ant` CLI added it on September 3, 2026. It creates and updates agents, environments, skills, memory stores, and deployments from files in a repository.

The team describes each resource in a file, then runs:

```bash
ant apply
```

The command prints a plan, and the team approves it to create or update the resources. It also writes a lockfile, `claude-lock.json`, which should be committed so that later runs update the same resources instead of creating new ones.